`compaction_control` was the argument of `client.beta.messages.tool_runner()` that turned on client-side compaction in the `anthropic` Python SDK 0.x. Version 1.x removes it in favour of server-side compaction, a beta feature. The replacement call passes the `compact-2026-01-12` beta and a `compact_20260112` edit in `context_management`.

```python
# 0.x
runner = client.beta.messages.tool_runner(..., compaction_control={"enabled": True, "context_token_threshold": 100_000})

# 1.x
runner = client.beta.messages.tool_runner(
    ...,
    betas=["compact-2026-01-12"],
    context_management={"edits": [{"type": "compact_20260112", "trigger": {"type": "input_tokens", "value": 100_000}}]},
)
```